Consider a router that sends some turns of a conversation to Claude Opus 5.6 or Claude Fable 5 after an earlier turn came from Claude Fable 5.1. The thinking blocks from that earlier turn get dropped, because neither model is on the short list of readers. Routing to Claude Mythos 5.1, Claude Fable 5.2 or Claude Mythos 5.2 is different, as those three can read them. The cause is that Claude Fable 5.1 binds its thinking blocks to the producing model.